**Late results and the first result's `status`**

A late result is a second or later `tool_result` block for the same tool call, sent once slow work has output. On the Claude Messages API, a call accepts late results only if its first `tool_result` has `status: "running"`. The other two values, `completed` and `failed`, don't make a call async. A first result without `status` is final, regardless of what its `content` says.

```json
{ "type": "tool_result", "tool_use_id": "toolu_01", "status": "running", "content": "Tests are still running. Job ID: job_7." }
```